**Q: Got a role ID. How do I see what that role is allowed to do? Go SDK.**

A: Call `client.Organization.RBACRoles.Permissions.List`. In the Anthropic Go SDK (anthropic-sdk-go), `Permissions` is nested under `RBACRoles`, the resource for an organization's role-based access control (RBAC) roles, and its `List` method returns the permissions of one role. The arguments are a context, the role ID as a string, and an `anthropic.OrganizationRBACRolePermissionListParams` query. The request goes out as GET /v1/organizations/rbac_roles/{rbac_role_id}/permissions. What comes back is `*pagination.PageCursor[anthropic.RBACRolePermission]`, a cursor-paginated result of permission objects, along with an `error`.

```go
// client is your SDK client; ctx is a context.Context
perms, err := client.Organization.RBACRoles.Permissions.List(
	ctx,
	rbacRoleID,
	anthropic.OrganizationRBACRolePermissionListParams{},
)
```